**Q: I added `anthropic-user-profile-id` to my raw HTTP calls. That alone charges the linked customer, right?**

No, the header by itself leaves the bill with you. Charging a customer through Claude Platform's Linked billing (beta) takes three pieces on a request sent as your operator service account:

1. The `anthropic-user-profile-id` header, naming the profile that holds the customer's connection.
2. The `user-profiles-billing-2026-10-01` beta header.
3. A `billing_policy` field in the request body with this value:

```json
{"type": "billing_policy", "bill_to": "user_profile"}
```

Verify the profile ID on every request. If it belongs to a different linked customer, Anthropic charges that other customer's organization, and you get no error to warn you.